The "Meeting SDK Windows 5-Minute Preflight Runbook" is a checklist in the Zoom plugin, a partner-built Claude plugin for planning, building and debugging Zoom integrations. It lives in Anthropic's GitHub repository `anthropics/knowledge-work-plugins`, at `partner-built/zoom-plugin/skills/meeting-sdk/windows/RUNBOOK.md`. Its opening instruction is "Use this before deep debugging." The runbook walks through the integration surface, credentials, lifecycle order, event handling and cleanup of a Zoom Meeting SDK app on Windows, then gives quick probes and a short decision tree.